**Reusing a red-team prompt set as an EFS smoke test**

*Asked by a QA engineer:* We've got a folder of nasty jailbreak prompts. Seems like ideal material for checking that Enterprise Frontier Safeguards (EFS) is wired up for Claude. We hold the bucket. Good idea?

*Answer:* No, use harmless content. When your platform holds the bucket, verification requests go through the workspace with EFS on and carry the customer's user profile ID in the `anthropic-user-profile-id` header. Anthropic attributes those requests to that customer, so your jailbreak prompts would be attributed to them too.

A bland prompt such as asking Claude for a greeting fits the rule. The sign that the setup works is new objects under `slab/` or `safeguards-data/slab/` in your bucket, unless another workspace already sends data there, which calls for a different check.